A mobile release manager hears that the privacy policy now lists a new category of collected data. The app's store listings still show the privacy summaries she filled in earlier, and she wonders whether they need attention.

The policy-monitor skill in the privacy-legal plugin of Anthropic's anthropics/claude-for-legal repository says they do. It states that Apple App Privacy (the "nutrition label") and Google Data Safety labels are self-declared and FTC-enforceable. In its account, a company that updates its privacy policy without updating its App Store label has a material, regulator-visible inconsistency. The skill calls for two checks: when the label was last updated, and whether it matches the current policy's data categories, purposes and sharing. She can give the privacy team each label's location and last-updated date for the practice profile, which lets the sweep flag a label older than the policy.